Turning a router into the main agent and handing it the returns work directly, as a skill and tools, was the first step in collapsing a sample multi-agent support desk. Two things were still outstanding when the plan was written up: nobody had run the with/without-skill check, and the code of the `returns` subagent was still in place. The step was labelled `v1` and measured against the starting system, `baseline`, in the worklist of the 2026-10-08 support-desk example plan kept in Anthropic's single-agent-loop-kit repository.